One import in a PHP file that defines a Claude Managed Agents agent and starts a session for it is easy to get wrong. The class that references an agent for a session has "AgentParams" in its name, yet it is not imported from the same place as classes like `BetaManagedAgentsAutoPolicy` or `BetaManagedAgentsMCPToolsetParams`. Those toolset, policy, web tool and MCP classes come from `Anthropic\Beta\Agents` in the Claude PHP SDK, while the beta agent reference is `Anthropic\Beta\Sessions\BetaManagedAgentsAgentParams`.

```php
use Anthropic\Beta\Agents\BetaManagedAgentsURLMCPServerParams;
use Anthropic\Beta\Agents\BetaManagedAgentsWebSearchToolConfigParams;
use Anthropic\Beta\Sessions\BetaManagedAgentsAgentParams; // Sessions, not Agents
```